A developer watching Claude begin a pricing task sees a script run before any costing happens and wants to know what it does. It is the first move of the quote-build skill in the Claude for Manufacturing plugin: finding the plant setup. Working from the task's own folder, and never using `cd` to move into the plugin, Claude runs a shared script:

```
python3 -I <this skill's folder>/../../shared/scripts/plant_setup.py find
```

Claude then does the script's `setup_page_first` step, reads the plant profile at `profile_path`, and reads any rate at `rates_path`, as the shared file `replies.md` directs. Later steps depend on these. The profile's cost map names the ERP field for each cost, and the `## Plant rates` file at `rates_path` supplies confirmed or placeholder rates when no `MFG_*` variable covers them.